`using Anthropic.Models.Messages;` imports the non-beta request types of the Anthropic C# SDK and pairs with `client.Messages.Create`. It fits any Claude API feature that needs no `anthropic-beta` header. For a feature gated by that header, both halves change: the import becomes `using Anthropic.Models.Beta.Messages;` and the call becomes `client.Beta.Messages.Create`. Each namespace defines its own `MessageCreateParams`, so the import has to match the client path being called.

```csharp
using Anthropic;
using Anthropic.Models.Messages;

AnthropicClient client = new();

var message = await client.Messages.Create(new MessageCreateParams
{
    Model = "claude-opus-5-6",
    MaxTokens = 1024,
    Messages = [ new UserMessageParam { Content = "Hello, Claude" } ],
});
```